As a workflow, hill-climbing on an eval (`/claude-api hillclimb`) assumes that measurement is already solved. It takes over where eval-building ends: the developer has an eval for a Claude-powered app, that eval is held fixed, and the goal is now to move one of its numbers. It does so by iterating on the app. A developer who has no way to measure the app yet is still at the eval-building stage, which comes first.